A tabletop-game companion app has one storyteller agent. For a Halloween event, its developer wants spookier instructions in a handful of games and looks for a prompt field in the request that starts a run. There isn't one at the top level.

In Claude Managed Agents (beta header `managed-agents-2026-04-01`), `model`, `system`, `tools`, `mcp_servers` and `skills` live on the agent, not in the CreateSession body. To change any of them for a single session, the session's `agent` field takes the `agent_with_overrides` form, with an `id`, an optional `version` and the replacement values:

```json
{
  "agent": {
    "type": "agent_with_overrides",
    "id": "agent_abc123",
    "system": "You narrate a haunted-manor adventure."
  },
  "environment_id": "env_abc123"
}
```

The override is session-local. Ordinary games keep referencing `"agent_abc123"` and get the storyteller's usual system prompt.